**The MCP notification stream in an AI application**

The notification stream in the Model Context Protocol (MCP) is a long-lived stream on which a server delivers change notifications to a client. In protocol version 2026-07-28, the client opens it with a `subscriptions/listen` request. An AI application that uses MCP keeps such a stream open for the changes it cares about. As soon as a notification arrives, the application does two things: it refreshes its tool registry, and it updates the capabilities available to the LLM. Delivery on the stream is best effort, so clients should also poll.